**How to Check and Share a Claude Code Cloud or Remote Control Session**

Sharing a session takes two stages: reading it in full, then creating the link. The reading is done in the **Verbose** view, which expands Claude's tool calls, on claude.ai or in Claude Desktop.

**Stage 1: read the session**

1. Open the **⋯** menu that follows the session title.
2. Choose **View options** or **Transcript view**. When neither one is listed, choose **More** first.
3. Choose **Verbose**.
4. Go through the conversation, tool calls included, looking for anything recipients shouldn't read.
5. If Claude handed work to subagents, open each subagent's row in the conversation and read its work.

Watch for results displayed as widgets or cards. Recipients can read tool inputs and results even when they sit behind a connector widget or an artifact card. Some items remain a card in **Verbose**; the findings list from `/code-review` is one example. In that case, assume that recipients can read the tool input and result behind the card.

Don't treat the server as your reviewer. It refuses to share sessions in some cases, but a session that it permits you to share may still hold sensitive content. If your check turns up something recipients shouldn't see, leave the session set to **Private** and stop here.

**Stage 2: create the link**

1. Select **Share** at the top of the session.
2. Pick **Team** or **Public**; your plan offers one of the two.
3. Select **Copy link**.
4. Send the link to your recipients.